A trainer onboarding new advisors gets a pointed question from the room: once I've picked the accounts, can the assistant second-guess me by adding or removing some?

According to the account-only systems rules in Anthropic's Claude for Financial Advisors plugin, which apply to custodians and other systems that record accounts and owners but not households, Claude is told to take the advisor's confirmed set as given. Four prohibitions spell this out. Claude is never to add an account because its owner's name matches, and never to drop one because its title looks different. It is never to widen a single account the advisor named to its household, and never to narrow a household to one account. The trainer can explain the logic simply: which accounts make up a household is the advisor's to say, and names alone can't settle it.